**Q: If Claude passes my MCP tool a bad argument, how should the error be worded?**

A bad argument is a problem that Claude can fix itself, so the message should say how to correct the call.

Say a staff member wants a meeting room at 2 p.m., and Claude gives the `book_room` tool the hour 2 when the tool expects 14. A useful error message is:

```plaintext
Rooms can't be booked at 2 a.m. Use a 24-hour clock, such as 14 for 2 p.m.
```

The first sentence names the problem with the value that arrived. The second gives the format the tool expects, with a concrete example, so Claude has what it needs to call `book_room` again with 14.